A logistics company prototyped its dispatch assistant on the Claude API, where it dials down Claude's work on routine status questions midway through a chat. Production may land on Google Cloud or Microsoft Foundry, and the engineers worry about having to swap models.

They are using per-message effort, a Messages API beta in which a `role: "system"` message with empty `content` carries a new level in `output_config.effort`. It requires the `mid-conversation-output-config-2026-07-01` beta header.

Three of their options match the Claude API's model list exactly: Claude Models on Google Cloud (Anthropic managed), Claude Models on Google Cloud (Google managed) and Microsoft Foundry (hosted on Anthropic). Each supports the beta on Claude Fable 5.2, Claude Mythos 5.2, Claude Fable 5.1, Claude Mythos 5.1, Claude Opus 5.6, Claude Opus 5.5, Claude Opus 5, Claude Sonnet 5.6, Claude Sonnet 5.5 and Claude Haiku 5.5. Microsoft Foundry (hosted on Azure) has a shorter list.